An engineering consultancy has a long-standing cloud account and offices on two continents. Its infrastructure lead, Oluwaseun, is comparing Claude offerings with three wishes: model requests should go through the firm's own cloud provider, there should be a choice of more than one region for data, and chat history should sit on each laptop.

All three point to Claude Desktop on third-party (3P), the deployment mode of Claude Desktop that sends inference through a provider the organization configures. It can connect to your cloud provider for inference, it offers data residency in multiple regions, and it stores conversation history on the device. Claude Enterprise provides none of these three, so an Enterprise subscription would not satisfy Oluwaseun's list.